**Does blocking external browsing in the Claude desktop app affect Cowork and chat too?**

*My assumption was that `disableBrowserExternalNavigation` is a Code tab thing. People on our team also use Cowork and chat in the desktop app, so they'd keep their built-in browser there, right?*

No, they would lose it. When the managed setting `disableBrowserExternalNavigation` is `true`, the built-in browser in the desktop app's Cowork and chat is switched off, and that holds for people as much as for Claude.

The Code tab behaves differently. There, external browsing in the Browser pane stops, while previews of localhost dev servers continue to work. The key belongs in your organization's managed settings, only the JSON Boolean `true` activates it, and the terminal CLI pays no attention to it.